Priya runs the internal gateway that her company's Claude Desktop installs send requests through. She wants each employee to sign in with the company account they already have, so the gateway receives a token for that person.

Claude Desktop on 3P handles this with the managed-configuration key `inferenceIdpOidc`, shown in the app as "Identity provider (OIDC)". It is an object, available since version 2.7032.0, that describes the organization's OpenID Connect identity provider. Priya sets `inferenceCredentialKind` to `external-idp`, which is the case where the object is used, and registers the redirect URI for the sign-in flow chosen in `inferenceIdpAuthFlow`. The user's token is then sent as the Bearer credential to her gateway, proxy, or server.

One job stays on her side: the gateway must check the token's audience claim (`aud`). Without that check, it accepts any token from her tenant.